Availability of turn-scoped system messages, the beta that sets `clear_at: "next_user_message"` on a `role: "system"` entry so the model sees it for one turn, matches that of other mid-conversation system messages in the Messages API. The models are `claude-fable-5-2`, `claude-mythos-5-2`, `claude-fable-5-1`, `claude-mythos-5-1`, `claude-fable-5`, `claude-mythos-5`, `claude-opus-5-6`, `claude-opus-5-5`, `claude-opus-5`, `claude-sonnet-5-6`, `claude-sonnet-5-5`, `claude-haiku-5-5` and `claude-opus-4-8`. The platforms are also the same. Requests need the beta header `mid-conversation-system-clear-at-2026-08-21`.